**Unknown permission value on a custom tool call: run it or not?**

*Claude Managed Agents (beta), Python. I default to executing anything that isn't denied. Reasonable?*

Reverse that default and run a tool only on an explicit `allow`. Each tool-use event has an `evaluated_permission` field. Anthropic's reference custom tool loop (Python 3.11+, `anthropic` 2.19.0+) treats it as the call's state until a confirmation or result lands in its `states` dict:

```python
def next_step(call):
    state = states.get(call.id, call.evaluated_permission)
    if state == "ask":
        return confirm
    if call.type != "agent.custom_tool_use" or state in ("deny", "closed"):
        return None
    if state == "allow":
        return run
    raise RuntimeError(f"Not running {call.id}: its permission is {state}")
```

`confirm` asks the user, and `run` executes the tool. The function fails closed: a custom tool call in any state other than `ask`, `allow`, `deny` or `closed` raises `RuntimeError`, and the tool never starts.